When an acquired company's contracts already sit in Google Drive, Box, SharePoint, or a deal data room (VDR) that remains open after closing, the attorney only needs to supply a folder path or folder name. Claude is then instructed to search that location and, document by document, capture filename and path along with counterparty name, contract type and assignment clause text. Change of control wording is captured where it exists and annual value where the contract states it. This is the connected repository path of the `--contracts` mode in integration-management, a skill in the corporate-legal plugin of Anthropic's claude-for-legal.